**Two engineers talk through a Go worker**

Priya and Tom maintain a Go worker for Claude Managed Agents (beta, header `managed-agents-2026-04-01`). The worker runs on their own hosts, claims sessions for a self-hosted sandbox, and wraps an MCP server for a ticketing system.

**Tom:** The ticketing server froze this morning, and the agent got nothing back for over five minutes.

**Priya:** Does our MCP client have a timeout?

**Tom:** No. I assumed something would catch it.

**Priya:** Something does, eventually. In Go, a hung call to a wrapped MCP server stays unanswered for 325 seconds when the client has no timeout. Then the worker's tool call limit fires and converts the call into an error tool result.

**Tom:** And nothing in between?

**Priya:** No error tool result until that backstop. That is the reason to set a timeout on the MCP client. Without one, the backstop is the only thing that ends the hang: 325 seconds for Go and Python workers, about a minute for TypeScript.

**Tom:** Is that what happened with `lookup_customer` last week? That call never came back.

**Priya:** Different failure. `lookup_customer` is our custom tool, and a custom tool has to be served by a worker or by a client. We had removed it from the worker, and no client handled it. With nobody serving it, the call did not return, and the session sat `idle` with stop reason `requires_action`.

**Tom:** So that status means a missing handler?

**Priya:** It did that time. A call that needs our tool confirmation shows the same status, so check both.